**`claude-code/index.d.ts` in a mod's type definitions**

`claude-code/index.d.ts` is one of the declaration files Claude Code generates in a mod's `.claude-plugin/types/` directory. It declares every event together with its input and its result, every namespace and method of the mods API (the `$` object that hooks receive), and the elements each surface can draw. Its contents match the running Claude Code version; mods themselves call for v2.1.287 or later. To look up an event or a method, search the file for its name, for example `'tool.call'`.